`claudeMd` is the managed CLAUDE.md in Claude Code's server-managed settings. As of version 2.1.260, it no longer triggers the security approval dialog. The change was limited to that setting: hooks, shell-command settings, sandbox settings and unsafe `env` settings delivered through server-managed settings still require approval.